Users of a genealogy app paste in transcribed parish records, sometimes enormous batches of them. The developer wants to measure each batch first and split the oversized ones before sending them to Claude Fable 5.2 on Amazon Bedrock.

Token counting is the Claude feature for measuring input size, and it is GA (generally available) on Bedrock for Claude in general. Its status for Claude Fable 5.2 and Claude Mythos 5.2 on Bedrock is different: unconfirmed, meaning that nobody has verified it either way. Bedrock serves these two models only on the `bedrock-runtime` endpoint, so the general Bedrock status doesn't decide the matter for them.

Unconfirmed isn't a "no", and it isn't a promise. The developer should try token counting with the exact model on Bedrock before building the splitter around it, and keep another way of sizing batches in case it doesn't work.